**Moving a memory-backed agent to Claude Sonnet 5.6**

A team switching its agent to Claude Sonnet 5.6 or Claude Opus 5.6 should run tests on whether needed details reach the memory files before old tool results are cleared. The reason lies in how the Claude API prompts saving when the memory tool is combined with context editing (beta). There are two prompts: the memory tool tells Claude to save progress as it goes, and the API warns Claude to save important information when the context nears the clearing threshold. That second prompt, the API's warning, is not sent on these two models.